A trivia-night app has launched a second Claude workspace, and its telemetry should reach the same dashboard as the first. The developer plans to add it by script, using the team's Console Admin API key.

The Claude Admin API request that adds a workspace to an OpenTelemetry destination is:

```
POST https://api.anthropic.com/v1/organizations/telemetry_destinations/{destination_id}/workspaces/{workspace_id}
```

This request is a sensitive action, as are adding, changing and deleting a destination and removing a workspace from one. A Console Admin API key can't perform these whether **Allow API keys to perform sensitive actions** is on or off, because it isn't linked to a user or service account.

The script should send an access token with the `org:admin` scope. If it had to run in a tool limited to API keys, it would need that setting on, plus a personal key or service account key scoped to the organization. The setting extends the same power to leaked keys.